Bundle repositories endpoints, part of the Claude Tag API, offer a get operation and an update operation. Get returns the GitHub repositories that a Bundle lets Claude write to and those it lets Claude only read. Update replaces each list sent, removing any entry left out, and keeps a list that isn't sent. The API is in beta, with the header `experimental-claude-tag-2026-10-21`, and only Claude Enterprise organizations can use it.